Marisa leads a platform team whose colleagues use a shared bundle of code review instructions in claude.ai. She has revised the files and wants one shell command that publishes the update.

Her organization is on Claude Enterprise, so the Create Plugin Version endpoint of the Plugins API fits. It adds a version to an organization-owned Plugin from uploaded files:

```bash
curl https://api.anthropic.com/v1/organizations/plugins/$PLUGIN_ID/versions \
    -H 'Content-Type: multipart/form-data' \
    -H 'anthropic-version: 2026-10-21' \
    -H "Authorization: Bearer $ANTHROPIC_API_KEY" \
    -F 'files[]=@/path/to/file'
```

`$PLUGIN_ID` holds the Plugin's ID, which is prefixed `plugin_`. The key must be an Admin API key with the `write:plugins` scope. The path can point to a single `.zip` or `.plugin` archive, and the files must include the manifest `.claude-plugin/plugin.json`. Only a Plugin in a `manual` marketplace takes uploads. The new version is served to members unless the Plugin's served version has been pinned.